After a long site meeting with a client and two subcontractors, a renovation contractor has a Plaud voice recording and very little time. By evening he needs to know who agreed to do what, and he owes the client a message confirming it.

The Plaud plugin for Claude covers each step, according to its Claude marketplace listing. The listing says that users can browse their recording library, read transcripts, get AI summaries, extract action items and draft follow-up emails, "all through natural conversation." The contractor can therefore ask in ordinary sentences: first to see his recordings, then for the transcript or a summary of the meeting, then for the action items, and last for a draft email to the client. This is possible because the plugin connects his Plaud AI voice recordings to Claude.